**Worked example: adding a business object with the Workday Developer Agent plugin**

A developer wants to add a business object to a Workday Extend app, working from Claude Code with the Workday Developer Agent plugin.

*Starting state.* She holds a Workday Developer Platform account, which the plugin requires. She has installed the Workday Developer CLI (`wdcli`), downloaded from the Workday Developer Portal, and signed in. She then added the Workday Developer Agent extension to Cursor and signed in, although VS Code is equally an option, and finished by installing the plugin in Claude Code.

*What the plugin brought.* It includes a skill telling Claude when to delegate, a local MCP server started through `wdcli`, a session start hook, and a `/dev-agent-doctor` command. The hook checks whether she opened Claude Code in an Extend project.

*The request.* With her Extend project open in Cursor, she gives Claude one of the example prompts from the plugin's marketplace listing:

```
Add a business object
```

The listing's other two suggestions, "Scaffold a new page in my Extend app" and "Fix this WQL query", are entered the same way.

*The session.* Workday Developer Agent runs in the Developer Agent panel inside Cursor. There she watches the live session, and every gated edit is hers to approve or reject.

*The result.* Claude then gives her a summary of what changed.